Your Anthropic account team should hear from you before you create any Claude Platform user profiles (records that separate each customer's requests) if your end users can't direct or prompt the model. End users are the people outside your company who use your product or service. The account team is also who to ask when Anthropic hasn't said that your platform needs user profiles, or when part of your product leaves you unsure. Without an account team, ask Anthropic support.